Contract Reasoning, a skill in Anthropic's Claude for Healthcare plugin, reads all the contracts in a corpus through parallel extraction passes that use no tools. Whatever those passes can't finish is rescued by reader agents. The cited findings are filed into a local SQLite database, and the answer shown in chat is composed from those stored findings. Its README states that every claim carries a quote that was verified against the contract document at the moment it was recorded.